Each morning, the superintendent of a construction site has to decide whether crews pour concrete, run the crane or move to indoor tasks. He is looking for a weather add-on for Claude that is meant for this kind of go-or-wait call, and he wants to know what purpose its description states.

The Claude marketplace listing for the Vaisala Xweather plugin names that purpose. According to the listing, the plugin is designed to support operational decisions based on observed and forecast conditions. Both inputs matter for his call: observed conditions describe what the weather is or has been, and forecast conditions describe what is expected. The listed tools include `xweather_get_current_weather` and `xweather_get_current_weather_impacts` on the current side, and `xweather_get_forecast_weather` and `xweather_get_forecast_precipitation_timing` on the forecast side. He can add the plugin through the listing's "Add to Claude" link.